Who the other party to a Business Associate Agreement (BAA) is matters for a company planning to offer Enterprise Frontier Safeguards (EFS) to its customers on Claude models on Google Cloud (Google managed), where the feature is in beta. If the agreement is with Anthropic, the company's organization can't currently get EFS on this platform. If it is with the cloud provider, it still gives no permission to use EFS for traffic that includes protected health information (PHI).